**Rate limit of Update Plugin Marketplace**

Update Plugin Marketplace (`POST /v1/organizations/plugin_marketplaces/{marketplace_id}` in the Claude API) is limited to 60 requests per minute per organization. The allowance is not reserved for this method. All Plugins API requests that create, change, or delete something draw on the same 60 per minute. The method sets a marketplace's default installation setting and is available only to Claude Enterprise organizations, not to Claude Platform (Claude Console) organizations or those that have HIPAA readiness enabled.